**Deciding whether to run a custom tool call in Managed Agents**

When an agent in Claude Managed Agents asks for a custom tool, the client application executes the call and supplies the output as a `user.custom_tool_result` event. Running every request automatically skips a step, because the client should first check `evaluated_permission` to learn whether this call is one to run and answer. That field is found on the event announcing the invocation, whose type is `agent.custom_tool_use`.